Someone who wants to add a rule for reviewing hand-written code in the Anthropic SDK for TypeScript has one place to put it: under the heading "This repository's own rules" in the REVIEW.md file of anthropics/anthropic-sdk-typescript. A generator writes everything else in that file, so edits to the other parts are made in the generator. The file as a whole tells reviewers which problems count as Important, in addition to functional bugs, and which ones to leave unreported.